`claude-cli://` is a custom URL scheme that Claude Code registers with the operating system, much as `mailto:` links open an email client. When a link with this prefix is clicked, the browser or app hands the URL to the operating system, which recognizes the prefix and starts Claude Code. A new terminal window opens in the directory that the link specified, with the link's prompt in the input box. The user reads it, edits it if needed, and presses Enter to send.